A mining company's site network has no route to the corporate identity provider, yet the shift-handover agent on its self-hosted Claude Managed Agents server has to accept tokens from that provider.

The `jwks_file` field of an `auth.issuers` entry fits. It has no default and takes the path of a JSON Web Key Set file, which holds the issuer's signing keys. With the field set, the server reads the keys from that file and never contacts the OpenID Connect issuer.

```yaml
    jwks_file: /etc/cma/corp-jwks.json
```

Without the field, the server fetches signing keys over the network from two hosts: the host in `issuer_url`, and the `jwks_uri` host that the issuer's discovery document names. At another site where outbound connections are merely limited, the team could skip the file and admit both of those hosts.